Section 6, Study Intervention, of `FDA-Clinical-Protocol-Template.md` in the anthropics/healthcare clinical-trial-protocol skill has five subsections, the study intervention being the drug, biologic or device under study. 6.1 Study Intervention(s) Administration covers the description and the dosing and administration. 6.2 Preparation/Handling/Storage/Accountability covers acquisition and accountability; formulation, appearance, packaging and labeling; product storage and stability; and preparation. The remaining three are 6.3 Measures to Minimize Bias: Randomization and Blinding, 6.4 Study Intervention Compliance, and 6.5 Concomitant Therapy, which includes 6.5.1 Rescue Medicine.